**No character offsets when Claude cites my PDF?**

*I wrote a `case CitationCharLocation` branch that works for text documents. Switched to a PDF and the branch never fires. I assumed all documents were cited by character index.*

The location type depends on the kind of document. `CitationCharLocation` is for plain text. In the Claude API C# SDK, PDF documents produce `CitationPageLocation` citations, which point to pages: they expose `CitedText`, `StartPageNumber` and `EndPageNumber`. Add a second branch to your switch over the citation's `.Value`:

```csharp
switch (citation.Value)
{
    case CitationCharLocation c:   // plain text documents
        Console.WriteLine($"{c.CitedText} (chars {c.StartCharIndex}-{c.EndCharIndex})");
        break;
    case CitationPageLocation p:   // PDFs
        Console.WriteLine($"{p.CitedText} (pages {p.StartPageNumber}-{p.EndPageNumber})");
        break;
}
```

`TryPickCitationPageLocation` on the `TextCitation` entry is the alternative to the switch.